At a consultancy, Devon wants Claude Code to stop using the skills and custom commands that engineers write for themselves or check into client repositories, while the company's own set keeps working.

He adds `"skills"` to the `strictPluginOnlyCustomization` array, which is accepted only in managed settings:

```json
{
  "strictPluginOnlyCustomization": ["skills"]
}
```

With this lock, Claude Code no longer loads skills from `~/.claude/skills/` or `.claude/skills/`, and it drops custom commands from `~/.claude/commands/` and `.claude/commands/`. Skills and commands under directories passed with `--add-dir` stop loading as well.

Three groups survive: bundled skills, skills in the managed policy directory, and skills from plugins. The exception is skills-directory plugins, the plugin folders users keep under `~/.claude/skills/` or `.claude/skills/`, which stop loading. Devon can deliver company skills through the managed policy directory or a marketplace plugin.